Moving an application from the Claude API to a cloud platform need not mean giving up tool input that arrives during generation. On the Amazon side, Amazon Bedrock, Amazon Bedrock (bedrock-runtime) and Claude Platform on AWS support it. Claude Models on Google Cloud supports it in both the Anthropic managed and Google managed forms, and Microsoft Foundry does too. Counting the Claude API itself, that makes seven platforms, and all of them list fine-grained tool streaming as stable.